**WideSearch, GDPval and SWE-bench Pro all have outside authors. Does that mean those authors ran the Claude tests in Anthropic's cost guide?**

No. The benchmarks were published by others: WideSearch by Wong et al., GDPval by OpenAI, and SWE-bench Pro by Scale AI, all in 2025. The measurements in "Optimizing for cost and intelligence" are Anthropic's internal runs of those benchmarks, except where a reference says otherwise. The setups are Anthropic's too. GDPval was graded by a Claude model, and SWE-bench Pro used a 482-problem subset whose scores aren't comparable to the public leaderboard. When citing a number, credit the benchmark to its authors and the result to Anthropic's run.